**Is MCP's TTL a new idea?**

*Web dev here. The TTL on MCP list results sounds familiar. Is it borrowed from something I already know?*

It is. SEP-2549, the Model Context Protocol (MCP) proposal created 2026-04-09, cites alignment with web standards as one of its motivations and names two precedents: HTTP caching with `Cache-Control: max-age`, and DNS TTLs. Both have long shown that a time-based freshness hint is a simple, well-understood way to cut unnecessary refetches, and the proposal argues that MCP can benefit from the same pattern. If you understand `max-age`, you have the right mental model: the proposal describes the semantics of its `ttlMs` (time-to-live in milliseconds) field as analogous to it.